Updating a version number in a project and then running its tests draws on several built-in tools of the Claude Managed Agents beta. Looking at the file on the sandbox filesystem is the job of `read`. Swapping the old string for the new one inside that file calls for `edit`. Saving a summary as a file in the sandbox uses `write`. Executing the test command in a shell session falls to `bash`, the tool for bash commands.